**One place to configure a workspace header**

*Is there a client-level setting for HTTP headers in the Anthropic C# SDK? I'd like to set `anthropic-workspace-id` once at startup and forget about it.*

Yes: `ClientOptions.ExtraHeaders`. It takes header names and values, and the client sends them on every Claude API request that it makes. Build a `ClientOptions` object and pass it to the `AnthropicClient` constructor:

```csharp
using System.Collections.Generic;
using Anthropic;
using Anthropic.Core;

AnthropicClient client = new(new ClientOptions
{
    ExtraHeaders = new Dictionary<string, string> { ["anthropic-workspace-id"] = "wrkspc_..." },
});
```

Include the `Anthropic.Core` import shown above, and replace `wrkspc_...` with your workspace id. The property is set on the options object: writing `new AnthropicClient { ExtraHeaders = ... }` doesn't compile.